An SDK maintainer named Tomasz is tempted to delete the code that lets servers send log messages to clients, reasoning that the next protocol version after the deprecation might drop it. That code implements Logging (`logging/setLevel`, `notifications/message`) in the Model Context Protocol (MCP).

Deleting it that early would be premature. SEP-2577, the Final MCP proposal created on 2026-04-14, deprecated Logging together with Roots and Sampling, and it set a firm floor: every MCP specification version released within one year of the deprecating version's release MUST continue to include all three features, marked as deprecated. The proposal also required implementations that encounter deprecated capabilities to still handle them correctly. Tomasz therefore keeps his logging handlers for any version released inside that first year, and checks the current specification and changelog for the authoritative requirements.